**Is the Ruby class for Claude on Amazon Bedrock called `AnthropicBedrock`, like in Python?**

No, Ruby namespaces it as `Anthropic::BedrockClient`, and `require "anthropic"` loads it. A request to Claude Opus 4.6 on the `bedrock-runtime` endpoint looks like this:

```ruby
require "anthropic"

client = Anthropic::BedrockClient.new

message = client.messages.create(
  model: "global.anthropic.claude-opus-4-6-v1",
  max_tokens: 256,
  messages: [{role: "user", content: "Hello, world"}]
)

puts message.content.first.text
```

The call returns a message, and the reply text is at `message.content.first.text`. Watch the SDK version with this model: the latest Anthropic SDK sends API version `2026-10-21` by default, and models numbered 4.6 or lower don't support it on Bedrock. Pin the last major version before that default to avoid possible 400 errors.